**Q: Does Claude Managed Agents always run the agent's tools on Anthropic's machines, or can they run on mine?**

Either is possible, and the environment's `config.type` decides. It takes one of two values:

- `"cloud"` runs the container on Anthropic's infrastructure.
- `"self_hosted"` moves tool execution to your own infrastructure.

The container is the agent's workspace for a session, the place where its tools execute bash commands, file operations and code. The agent loop itself runs on Anthropic's orchestration layer, and what `"self_hosted"` relocates is tool execution. Choose `"cloud"` to have Anthropic host the container, and `"self_hosted"` when you want the tools to run on your side.